Writing integration tests for a subtitle-translation tool, a QA engineer wants one test case for each way an accelerated Claude call can end. The calls use fast mode, meaning Messages API requests on the Claude API with `speed: "fast"`, and the possible results form a short list.

- **Supported model**, such as Claude Opus 5.5: when the request runs at fast speed, the response's `usage.speed` is `"fast"`.
- **Model without fast mode:** the request returns an error.
- **Over a limit:** exceeding fast mode's rate limits, ramp limits, or capacity returns a `429` or `529` error. Ramp limits can produce a `429` after a sharp increase in usage, even below the rate limit.
- **Special case:** Claude Opus 4.6 lacks fast mode, but with the `fast-mode-2026-02-01` beta header the request succeeds at standard speed and `usage.speed` is `"standard"`. Claude Models on Google Cloud (Anthropic managed) returns `400` instead.